The `anthropics/anthropic-cli` GitHub releases page, at `https://github.com/anthropics/anthropic-cli/releases`, lists the newest `ant` CLI release. Compare it with your own version before signing in to a Claude Console organization with the `org:admin` scope, because that sign-in needs the latest version.

```bash
ant --version
```

Three install methods deliver the latest version: a curl script for macOS, Linux and WSL (Windows Subsystem for Linux), Homebrew for macOS, and `go install` for building from source.